**Q: How many internal champions does an agent pilot at a financial firm need, and who should they be?**

Two or three, and they should be senior users. Under the heading "Build your coalition," Anthropic's financial services guide to building autonomous AI agents advises partnering with 2-3 senior users who will champion the project. This belongs to Phase 1 of the guide's roadmap for Claude-powered agents on AWS, the phase in which an institution proves value with a pilot. The guide gives its reason in one sentence about those users: "Their feedback and credibility matter more than perfect technology."